**`Refusing to read`, write, or search a path**

Claude Code issues these refusals when it can't confirm that a file path still leads to the location its permission check approved. It evaluates permission rules first, then confirms the resolution again as the tool opens the file or begins the search. An example:

```text
Refusing to read /path/to/file: its symlink resolution changed after permission was checked (a link on the way now leads somewhere the check did not see). If a link in the working directory is being rewritten concurrently, stop that and retry.
```

Claude receives this as the tool result, the operation doesn't run, and usually no action is needed.